No divergence, a pending comparison, or a stated reason: Python code handling Claude API cache diagnostics (the prompt cache miss comparison) has these three outcomes to tell apart on a turn that passed a previous response's `id`. Two separate `None` checks are needed, because the outer one means nothing diverged and the inner one means the comparison is unfinished. All three outcomes are read from `r2.diagnostics`, where `r2` is that turn's response.

```python
def describe(r2):
    if r2.diagnostics is None:
        return "no divergence detected"
    if r2.diagnostics.cache_miss_reason is None:
        return "comparison still pending"
    return r2.diagnostics.cache_miss_reason.type
```